**Linked billing on Claude Platform**

Linked billing is a beta feature of the Claude API that lets a product bill its Claude API requests to a customer's own Claude organization. The developer builds an OAuth app, and the customer approves it a single time. That approval creates a connection, which pairs the customer's Claude organization with one of the developer's user profiles. A user profile is a record in the developer's organization that stands for one customer.